**Turning a Slack ID into a Claude Tag API ID**

Given only Slack's identifiers, you find the matching ID in the Enterprise-only, beta Claude Tag API by filtering a list. A workspace lookup uses the query parameter `slack_workspace_id`. A channel lookup pairs `slack_channel_id` with `slack_workspace_id`, which is mandatory there. Java writes the names as `slackWorkspaceId` and `slackChannelId`, PHP as `slackWorkspaceID` and `slackChannelID`, and both C# and Go as `SlackWorkspaceID` and `SlackChannelID`. The requests to send are List Slack Workspaces for a workspace and List Slack Channels for a channel.